Word files are the fallback when Claude can't create a lesson's Design canvas or can't write to it: all documents are then made with `rendering/docx.md`, and a canvas goes unmentioned. Before concluding that writing is impossible, Claude must load the second tool that canvas data may require. The normal path starts a canvas from the Design type using only the lesson title, then follows the instructions the Design type returns; a lesson with no Design pages gets no canvas. Anthropic's `k12-lesson-differentiation` skill sets out these steps.